**`RESUME-LINK` and `RESUME-LINK-BROKEN`**

`RESUME-LINK` is printed by every resumed run of `scheduled_review.py`, the Claude Cookbook's Python Claude Agent SDK repository reviewer. Continuity is working when it shows `same_session=True` and a steady `recalled_findings` count, the number of earlier finding ids that came back. A count that collapses gradually prints no marker, so set a threshold on it in your own alerting. `RESUME-LINK-BROKEN` fires when the session was lost, the echo of the prior review id was lost, or recall hit zero. It comes with exit code 0 and warrants an alert. By then the run has already saved a new baseline for the next cycle.